Zero data retention (ZDR) is available for Claude's computer use tool, the client-side tool that gives Claude screenshot, mouse and keyboard control of a desktop. The reason for eligibility is control over storage: the developer's application determines where computer use data lives and how it is kept. Eligibility does not mean that Anthropic never handles the data. Screenshots and action requests sent in API calls are processed by Anthropic, and the API and data retention policy governs those requests. Restrictions apply to Covered Models.